**Should the C# add-on packages also go to version 13?** I'm new to .NET and the Claude API. We reference `Anthropic` and `Anthropic.Foundry`, and I need API version `2026-10-21`.

Only the core package goes to 13. `Anthropic` 13.0.0 is the first C# SDK version to use Claude API version `2026-10-21`. The companion packages move to 1.0.0: `Anthropic.Bedrock`, `Anthropic.Vertex`, `Anthropic.Foundry`, `Anthropic.Aws`, `Anthropic.GoogleCloud` and `Anthropic.Mcp`. Version 1.0.0 of each needs `Anthropic` 13.0.0.

For your project, that means `Anthropic` 13.0.0 and `Anthropic.Foundry` 1.0.0 in the same upgrade. A successful install won't reveal a missed package, because an earlier version still installs next to 13.0.0 but can fail when it runs.